**Which volumes does a memory-enabled session container require?**

None are needed for memory. A developer writing the `docker run` command for a one-session container in self-hosted Claude Managed Agents (beta) can leave out any host bind mount for memory store directories: the SDK worker sends changed files to the store before the container ends, and throwing the container away removes whatever was on its disk. That upload depends on how the container stops, so end it early with a signal that the entrypoint maps to cancellation and avoid killing it. The one filesystem requirement for memory is that the image provide a writable `/mnt/memory`.